**Q: How do I find which messages a Claude API review case covers? Do I have to page through them, and why is the user sometimes blank?**

Look at the `transcripts` array on each case returned by the beta List Review Cases endpoint (`GET /v1/compliance/review/cases`). It lists the flagged messages and always has at least one entry. The array isn't paginated, so there's no cursor to follow within a case.

```json
"transcripts": [
  { "item_id": "item_id", "user_profile_id": "user_profile_id" }
]
```

`item_id` is the ID of the flagged message, and `user_profile_id` is the ID of the user profile that the message belongs to. The latter is null in two situations: the message belongs to no user profile, or the profile can no longer be looked up.